The Quick Diagnostic Checklist in the Zoom plugin's "Common Issues" guide for the Zoom Video SDK on Windows pairs each symptom with a likely cause and a solution. Build errors are attributed to include order or missing headers. An abstract class error is attributed to delegate methods that haven't been implemented. A "DLL not found" error means the DLLs were not copied, and the listed solution is to copy the SDK's `bin\` folder to the output directory.